**`limiter.wrap`** is how the meeting-automation guide of the partner-built Zoom plugin for Claude (anthropics/knowledge-work-plugins) applies a Bottleneck limiter to a Zoom API function. Bottleneck is a JavaScript rate-limiting library, and `limiter` is an instance of it. The guide passes its meeting-creation function, `createMeeting`, to `wrap` and stores the result as `createMeetingLimited`, a rate-limited version of that call.

```javascript
const Bottleneck = require('bottleneck');

const limiter = new Bottleneck({
  minTime: 100,  // 10 requests per second max
  maxConcurrent: 5
});

const createMeetingLimited = limiter.wrap(createMeeting);
```